A `budget` of `"type": "limit"` sets a hard cap on a session's list-priced spend in Claude Managed Agents (beta). It is optional on CreateSession:

```json
"budget": {
  "type": "limit",
  "max_list_cost": { "amount": "2500", "currency": "USD" }
}
```

The `amount` is a string counted in cents, so this example means $25, not $2,500. `USD` is the only currency. A session update can later change or remove the budget, but it can never add one to a session created without it.